**Changing a spend cap after a session starts**

The spend limit on a Claude Managed Agents session is not fixed once chosen. It can go up, come down, or be taken off entirely, though only on a session that had a budget from the start. A new limit must stay above the list cost already consumed, or the request returns a 400. For an existing `session` in Python with `anthropic>=0.121.0`, a change to fifty cents looks like this:

```python
client.beta.sessions.update(
    session.id,
    budget={"type": "limit", "max_list_cost": {"currency": "USD", "amount": "50"}},
    betas=["managed-agents-2026-04-01"],
)
```

All three kinds of change go through `sessions.update`.